**The Locked down security profile**

Locked down is the example security profile (a starting set of configuration keys) for running Claude Desktop on third-party (3P) in air-gapped or maximally restricted environments. The app's own traffic goes only to the organization's inference endpoint and OTLP collector, with some additions. At session start it reaches `downloads.claude.ai` for the VM bundle and the Claude CLI binary, unless the offline installer is deployed. Code sessions reach GitHub and a repository's `origin`. Claude's virtual machine also continues to check directly for its own updates.